After an admin adds a service for the first time from the **Claude's connectors** tab in Claude Tag, Claude can use it in every Slack workspace and every channel, with no further assignment. The access stays that wide unless someone narrows it. The cause is visible on the connector's page: under **Assign access**, the list of places where Claude can use the connector, the first credential sits in the **Access** column of the **Slack** row.